**A blank panel where the slides used to be**

Deshawn, a public affairs specialist, had Claude build a briefing deck in a chat on his old computer. He moved his Claude Desktop data to a new computer with an exported zip file, opened that chat, and clicked the deck. The side panel came up empty.

The deck is an artifact, and in Claude Desktop connected to Claude for Government, the export zip file leaves out the artifacts that Claude made, apart from the output files that Claude built them from. An artifact in an imported chat or task therefore opens an empty side panel. To get it back, Deshawn asks Claude in that same chat or task to make the artifact again. Anyone who wants to keep a design or deck through a move should export it first.